# Runbook review: Admin API key rotation for Claude organizations

A teammate submitted this draft runbook covering Admin API keys, the keys that programs use to manage Claude Console and Claude Enterprise organizations:

```text
A. Enterprise Admin API key: wait for it to expire.
B. Console Admin API key: delete it, then create a new one.
C. Key that reads other organizations: recreate it in claude.ai.
```

**Comment on A.** No expiry will arrive. Enterprise Admin API keys, which manage Claude Enterprise organizations, have no expiration, so the runbook needs an explicit deletion step.

**Comment on B.** The sequence is reversed. Creation comes first, using the standard steps for a Claude Console organization. Then switch the program and verify that its calls succeed. Deletion is last, and the runbook should name the place: the Claude Console's **Admin keys** page, https://platform.claude.com/keys/admin-keys.

**Comment on A and B together.** Separate procedures aren't needed. Console and Enterprise keys share one create, switch, delete flow; the creation steps and the deletion page are what vary by kind.

**Comment on C.** A key created in claude.ai is limited to the creator's organization, so the replacement would lose access to the others. Cross-organization keys fall under Centralized Management. Provided the parent organization is enrolled and includes a Claude Enterprise organization, such keys are created and deleted under **Identity and access** on the admin.claude.com **API keys** page (https://admin.claude.com/api-keys). Without that, the runbook should say to create one key per organization.

Suggested rewrite:

```text
1. Create the new key (cross-organization keys: admin.claude.com).
2. Switch the program and check that its calls succeed.
3. Delete the old key.
```